Mei keeps forwarding links to external Claude Code documentation to her data platform team, and nobody replies. Meanwhile her own best prompts stay on her laptop.

The Claude Code champion kit calls the fix "share what you discover," one of three behaviors for the teammate who drives adoption. Mei should post prompts, screenshots and small wins from her own work, and put them where the team already reads: an engineering channel, a standup thread, or a pull-request description. Examples drawn from the team's own codebase are more persuasive than any external documentation, because colleagues can see exactly how Claude Code applies to problems they share with her. A screenshot of the prompt she ran on the team's repository, posted in the engineering channel, therefore does more than another forwarded link.